**How Claude chooses among tools without reading their code**

When a person asks Claude for something and several tools on an MCP server could help, Claude has no access to the implementation of any of them. Its choice of tool, and its choice of values to send, rest entirely on what each tool is called, how it is described, and which inputs it accepts. A behavior that exists only in the function body, and appears in none of those three places, is unknown to Claude. The name, description, and inputs are the whole of what Claude reads about an MCP tool.